A plumber who runs his own business returns missed calls between jobs, since any of them might be a new customer. One number has rung three times without leaving a voicemail, and a follow-up text contains a shortened web address that hides where it leads.

According to its Claude marketplace listing, the Malwarebytes plugin gives instant scam verdicts, domain ownership details and risk levels for unknown callers, shortened URLs and suspicious messages. The listing presents these as checks to run before a person clicks, calls or replies. The plumber could have the number and the short link verified from Claude, against Malwarebytes threat intelligence, and then decide whether to ring back or open the link. If the link points to an unfamiliar site, the domain ownership details concern who is behind it.